**Twelve modules import `httpx`. Which ones matter for `anthropic` 1.x?**

*Some call our billing service, and a couple configure the Anthropic client. I can't tell what to change.*

Review all twelve, and edit only those that hand `httpx` objects to the SDK. In 1.x the `anthropic` Python SDK moved its HTTP layer from `httpx` to `httpx2`, the API-compatible, maintained fork with the same classes and behavior. The change matters where objects cross the SDK boundary.

Search for `import httpx` and `from httpx`, then follow what each module builds. The modules that configure the Anthropic client are your candidates. The billing calls are an unrelated use of `httpx` and stay as they are, so `httpx` remains a declared dependency for them. Any module that ends up importing `httpx2` directly should have it declared as `httpx2>=2.0`.